A wedding-planning app's developer has drafted a prompt prefix that reads "use your slide-making ability and follow its steps," assuming that Claude must be told explicitly when to reach for it.

With Agent Skills in the Claude Messages API, the matching is automatic. A request to `claude-opus-5-6` makes the PowerPoint Skill available and enables the required code execution tool (Python shown):

```python
container={"skills": [{"type": "anthropic", "skill_id": "pptx", "version": "latest"}]},
tools=[{"type": "code_execution_20260521", "name": "code_execution"}],
```

When the user asks for a presentation of venue options, Claude determines that the PowerPoint Skill is relevant and loads its full instructions. It then runs the Skill's code to build the presentation.

This staged loading is called progressive disclosure. At the first level, Claude loads each Skill's metadata, its name and description, at startup. Loading the full instructions for a matching task is the second level.